Runway Dev, a plugin in the Claude marketplace, describes its audience in these words: "developers integrating generative media into apps, products, tools and pipelines." Generative media here means video, image and audio generation, which the plugin helps such developers integrate through Runway's API, using models from Runway and from other providers.